Logging in a third time changed nothing. A developer on a ceramics marketplace had run `ant auth login` again and again, but Terraform still acted with some other credential. Earlier that morning, in the same shell, he had exported a token to test a script.

That export explains the symptom. The Anthropic Terraform provider (beta) normally uses the profile that `ant auth login` saves, a named configuration file holding the login. Two environment variables outrank it: `ANTHROPIC_API_KEY` and `ANTHROPIC_AUTH_TOKEN`. When the shell exports either one, the provider takes that variable and passes over the login.

The fix is to remove whichever variable is present, not to repeat the sign-in:

```bash
unset ANTHROPIC_AUTH_TOKEN
terraform plan
```

Had the leftover variable been the API key, the command would be `unset ANTHROPIC_API_KEY`.